**Q: What actually happens in the other litigation-legal commands after I edit my profile? Concrete examples would help.**

The `/litigation-legal:customize` skill in Anthropic's claude-for-legal repository gives three examples of downstream effects.

Switching your side from mixed to defense-only makes `/matter-intake` stop asking the plaintiff-side questions. `/demand-draft` still works for defense-side pre-suit demands, but its starting frame is different.

Tightening the high-risk threshold in risk calibration routes more inbound demands and subpoenas through `/matter-briefing` and `/oc-status`.

Adding a new standing outside counsel (OC) for IP matters makes `/oc-status` include that firm in its weekly sweeps for IP-tagged matters.

The skill tells Claude to explain effects like these before confirming and writing a change.